Kenji started Claude Code in his project folder on his laptop. During the work, Claude read a config file in his home directory and opened his hosting dashboard in the browser, where he was already logged in. A friend asks for a link to see how the outage got fixed, and Kenji figures only the project folder is involved.

His was a Remote Control session, and sharing one shows more than the usual conversation. Recipients can see the contents of files Claude read on the sharer's computer during the session, including files outside the folder the session started in. They can also see text and screenshots of pages Claude opened through the Claude in Chrome extension, including sites where the sharer is signed in.

The home-directory config and the dashboard pages would both be readable, so Kenji should review them first and keep the session **Private** if they shouldn't go out.